`/math-proof:solo`, from Anthropic's math-proof plugin for Claude Code, takes exactly one setting before the problem: `DIR=path`. Round and wave settings belong to `/math-proof:siege`. If another leading token has the form NAME=value, where NAME is a word of two or more capital letters and underscores and value is a whole number, the skill tells Claude to explain this in one sentence, to mention that the problem can be supplied as a file path if the token is part of it, and to stop.